**No revocation step follows programmatic MCP tunnel setup**

Nothing has to be cleaned up on the authentication side once the setup component has provisioned a Claude Platform MCP tunnel (research preview) in the programmatic-access Docker Compose flow. You can move straight on to writing the proxy config. The reason is lifetime: the tokens involved lapse on their own, after 1 hour under the default setting. These are Workload Identity Federation tokens, a different credential from the tunnel token stored in `data/tunnel-token`.